**How to choose scopes for an app that manages Zoom Phone monitoring groups**

These steps use the granular OAuth scopes reference in the Zoom plugin for Claude (anthropics/knowledge-work-plugins). A granular scope is the permission string that the reference lists beside a Zoom API endpoint. Every scope below is shown with `:admin`, and each also exists with `:master` in its place.

1. **Find the groups.** To get a list of monitoring groups on an account, use `phone:read:list_monitoring_groups:admin`. Opening one group by its ID is a separate endpoint with a separate scope, `phone:read:monitoring_group:admin`. An app that shows a list and then a detail view calls both endpoints.

2. **Manage the groups themselves.** Creation is listed under `phone:write:monitoring_group:admin`, updates under `phone:update:monitoring_group:admin`, and deletion under `phone:delete:monitoring_group:admin`.

3. **Show and add members.** Getting the members of a group uses `phone:read:list_monitoring_group_members:admin`, with a `list_` prefix and a plural noun. Adding members uses the singular form, `phone:write:monitoring_group_member:admin`.

4. **Remove members.** One scope, `phone:delete:monitoring_group_member:admin`, is listed for two endpoints: removing a single member from a group, and removing all monitors or monitored members from a group.

An app that calls all nine Monitoring Groups endpoints therefore draws on eight `:admin` scopes:

```
phone:read:list_monitoring_groups:admin
phone:read:monitoring_group:admin
phone:write:monitoring_group:admin
phone:update:monitoring_group:admin
phone:delete:monitoring_group:admin
phone:read:list_monitoring_group_members:admin
phone:write:monitoring_group_member:admin
phone:delete:monitoring_group_member:admin
```